The operations director at an architecture firm asks Rashid, its Claude Enterprise Owner, what a trial with thirty people would really tell them about unified Claude, which brings chat and Claude Cowork into one conversation.

A pilot can produce four things. It gives a before and after, setting the same members' spend ahead of the move beside their spend following it. It shows the work itself: what members begin handing to Claude and what they say about it. It shows how the limits fit, including who nears a spend limit, who reaches one and how requests for more arrive. And it lets Rashid see what changing a spend limit or model setting does before everyone is affected.

The firm can also skip it. An organization that moves all at once has identical data and controls, and it reads and adjusts as it goes.